**`fetch_doc`: a templated MCP resource in Python**

`fetch_doc` is an example of a templated resource, a Model Context Protocol (MCP) resource whose URI has a parameter, written with the MCP Python SDK. Registered at `docs://documents/{doc_id}` with the MIME type `text/plain`, it looks up `doc_id` in `docs` (documents stored by ID) and returns that document. When the ID is unknown, it raises a `ValueError`.

```python
@mcp.resource(
    "docs://documents/{doc_id}",
    mime_type="text/plain"
)
def fetch_doc(doc_id: str) -> str:
    if doc_id not in docs:
        raise ValueError(f"Doc with id {doc_id} not found")
    return docs[doc_id]
```